A developer at a property management company watches colleagues attach lease files in Claude.ai and ask questions about them. He is building an internal tool and wonders whether his own code can hand Claude a file in the same manner. It can. Claude.ai lets users upload PDFs, and the Claude API reproduces this with a PDF document block, a piece of message content of type `document` that carries the PDF as base64 data. In Python, he puts the block in a user message together with his question:

```python
messages = [{
    "role": "user",
    "content": [
        {"type": "document", "source": {"type": "base64", "media_type": "application/pdf", "data": base64_string}},
        {"type": "text", "text": "List the key dates in this lease."}
    ]
}]
```

Here `base64_string` is the lease PDF encoded as base64 text. He then passes `messages` to `client.messages.create` from the Anthropic Python SDK.